`enabledPlugins` is the Claude Code setting to use when you want to disable one plugin synced from your claude.ai account and keep the others. Claude Code loads every synced plugin as `<name>@synced`, so you add an entry with that name and the value `false` to `enabledPlugins`:

```json
"<name>@synced": false
```

This works for a synced plugin that your organization doesn't require. For turning off the whole sync instead, the setting is `"syncClaudeAiPlugins": false`, which requires Claude Code v2.1.273 or later.